**Q: If I switch idle cleanup back on after a rollback of self-hosted Claude Managed Agents, the idle timer starts over from that moment, correct?**

It doesn't. Idle cleanup deletes a session's `/workspace` files after the session has been idle for a set time, and the days when cleanup was off count toward that time.

Suppose your limit is 7 days and a session sat idle for 10 days while cleanup was disabled. That session is already past the limit when you reapply it. Within minutes, you can lose its `/workspace` files, along with those of every other session that's past the limit.

Copy the files that you want to keep first. Then put the limit back: `dispatcher.retentionDays` on Kubernetes, or `CMA_SANDBOX_WORKSPACE_KEEP` on Docker Compose.